**The Zoom plugin for Claude**

The Zoom plugin is a partner-built Claude plugin kept in the GitHub repository anthropics/knowledge-work-plugins, in the directory `partner-built/zoom-plugin`. Its README describes it as a plugin for planning, building and debugging Zoom integrations. Four kinds of help are named there: choosing the right Zoom surface (the Zoom product or interface to build on), shaping implementations, debugging failures, and routing into the right Zoom references. The README adds that it does this "without making the user read the whole doc tree first."